Noticing that a test case has stayed flat for several rounds, and then aiming the next change at it, contaminates the eval of a Claude-powered app. The test set is meant to stay held out during hill-climbing, the loop of changing the app and re-scoring it, so its movement cannot feed a proposal and proposals cannot mention its cases. In practice, focus cases come only from the train rows of the file tracking each case across rounds, `trajectory/scores.tsv`.